Incremental delivery of the response body is what streaming from the Claude API demands of an HTTP client in PHP. The Anthropic PHP SDK sends its traffic through whichever PSR-18 client it discovers in the project, PSR-18 being the PHP standard for HTTP clients, so the installed package matters. One client gets its streaming configuration from the SDK with no extra work when it is the one discovered, and that client, the recommended one, is Guzzle.